Mei, a UX researcher, wrote a summary of her customer calls, and her engineering lead said it felt abstract: he could not hear the customers in it. She wonders how much of their actual wording to include and how to label it.

Anthropic's product-management plugin includes a skill called synthesize-research, invoked as `/synthesize-research`, that answers both parts. It tells Claude that quotes are powerful evidence and should be included generously. The quotes are verbatim, pulled from each interview or piece of feedback to illustrate important points. Attribution goes to the participant type, not the participant's name. In Mei's report, a remark about a frustrating export step would be credited to something like "team administrator" or "new user" instead of to the person who said it. Following the skill, Claude would fill her findings with the customers' own words, each tagged by type of participant.